**Estimating extra work for tools and structured output on Foundry or Bedrock**

*I'm sizing a PHP project that may run Claude through Microsoft Foundry or Amazon Bedrock. It needs tool use and schema-shaped responses. Do those clients lose any conveniences I should budget for?*

Budget for two. Through at least version 1.22.0 of the Anthropic PHP SDK, the Bedrock `MantleClient` and Microsoft's `Foundry\Client` share the same gaps. Neither has a `->beta` property, which puts the beta tool runner, `$client->beta->messages->toolRunner()`, out of reach. Tool use on these clients means writing the manual tool loop in your own code. They also don't accept `StructuredOutputModel` classes, the SDK's structured output helpers, so you describe the response format with a raw schema instead. Choosing one of these clouds over the other doesn't avoid either task.